**Two buttons after a halt: Carry on, or Drop it**

A marina manager interrupts an agent that is reassigning berths for regatta week. The developer now needs "Carry on" and "Drop it" buttons.

In Claude Managed Agents (beta), the reassignment is a workflow run, an agent-written program running many agents, and an interrupt leaves it open. Both buttons send a `user.message`. Asking the agent to continue matters because the runs might be waiting for that message. Asking it to stop ends each run with `result` `{"type": "stopped"}`. With the Python SDK:

```python
client.beta.sessions.events.send(
    session_id,
    events=[{
        "type": "user.message",
        "content": [{"type": "text", "text": "Stop your runs."}],
    }],
)
```

Two states make the message return 400. If the session is `idle` with `requires_action`, answer the waiting tool calls first, although a session with async tools can accept the message. If it is `idle` with `budget_reached`, raise or remove the budget first.